Every day, Lucía logs in to her team's server by typing `ssh -i ~/.ssh/id_ed25519 alice@devbox`. In Claude Desktop she entered only `devbox` and left the key blank, and the app answers `SSH key not accepted`.

In Claude Desktop, `SSH key not accepted` or `Check your username and SSH key for <host>` means that the remote machine refused the login. The fix is to make the connection's settings match what works in the terminal. Set **SSH host** to whatever you type after `ssh`, either a `user@hostname` value or a name from `~/.ssh/config`. Set **SSH key (optional)** to any key file that you pass with `-i`.

For Lucía, that means `alice@devbox` in **SSH host** and `~/.ssh/id_ed25519` in **SSH key (optional)**. She reaches those fields through the environment selector, by hovering over the connection and clicking the gear icon.